Hundreds of millions of interactions a year were being handled by multilingual virtual assistants, and routine requests like balance inquiries and card replacements were automated by AI agents answering 24/7. Anthropic reported these results on October 30, 2025, when it described customer service as an already proven area and therefore a natural place for financial institutions to begin. The article was "Building AI agents for financial services".